Public links to artifacts shared with anyone who has the link usually stop working when a personal Claude account migrates to a Team or Enterprise organization. The artifact itself can still move, as a private copy. "Usually" is not "always": some shared links may keep working, and sharing can't be changed after the personal account closes. Turn off sharing before the move on any artifact you don't want left shared.